**Does Claude Platform have something like an access log for Anthropic staff? I can't work out what it would be called.**

It's called Access Transparency, and it gives you a record whenever someone at Anthropic views your data. You find those records in the Compliance API Activity Feed, where each one is an event of type `anthropic_access`. Checking for views by Anthropic personnel therefore means reading that feed and looking for those events.

Know the boundary before you rely on it. Access Transparency doesn't cover every piece of data in your organization, and an `anthropic_access` event is produced only when the access falls within what it covers. Automated safety monitoring, where no person sees your content, doesn't generate one either.